Thirty-two slots for subagent turns sit on top of the 128 ordinary turn slots of a default self-hosted Claude Managed Agents server that uses `store.backend: postgres`. The 32 is calculated as one quarter of the server's turn limit, and the result is never fewer than 4, however small that limit is. Halving the limit to 64 would leave 16 subagent-only slots. The turn limit itself is `scheduler.max_concurrent_turns`.